The beta header and the credential on a Claude API organization webhooks request fail in the same way. Organization webhooks (beta) are managed under `/v1/organizations/webhooks`, and a request there returns a `404` when it omits `anthropic-beta: webhooks-2026-10-07`. It also returns a `404` when it authenticates with a kind of credential that these requests don't accept. The accepted kinds are an Admin API key, an access token with the `org:admin` scope, and a personal or service account key scoped to the organization. The SDK and the CLI add the beta header for you.